**Why does our Claude Platform default workspace work for people I never invited, while the "research" workspace I made is closed to those same people?**

The two follow different access rules. The default workspace has no member list of its own, so each member's organization role determines access to it. An additional workspace such as "research" does have members, and people with the organization user or organization developer role get no access to it until they are explicitly added. That step repeats for every additional workspace they need. Organization admins and organization billing members are the exceptions, since they automatically receive Workspace Admin and Workspace Billing access, respectively, in all workspaces.